**How Anthropic reviews directory plugins**

Directory review is how Anthropic checks the plugins listed publicly in the directory. It includes automated validation and a security scan on every version of a listed plugin. For Owners of a Claude Team or Enterprise organization, these checks are relevant when deciding whether to keep the directory as a source of plugins for members.